Forest Canopy is one of the themes in the theme-factory skill, which lives in Anthropic's anthropics/skills repository on GitHub. A skill, in that repository's sense, is a folder of instructions, scripts and resources that Claude loads dynamically for specialized tasks. The theme is defined in the file `skills/theme-factory/themes/forest-canopy.md`, which describes it as "a natural and grounded theme featuring earth tones inspired by dense forest environments."